# How to build an approval queue for a session with async tools

An approval queue shows a reviewer the calls that need an answer. These steps apply to Claude Managed Agents (beta, header `managed-agents-2026-04-01`) with async tools, where scripts started by the agent make the calls.

1. **Reuse the statuses you know.** Async tools bring no new status, stop reason, or event type. Only the moments at which a thread's status changes are different.

2. **Don't treat `running` as an empty queue.** As long as the agent responds, a script computes, or the server runs a call, the thread stays `running`, even with another call waiting on you. The whole session goes idle only when none of its threads is `running`.

3. **Read `stop_reason.event_ids` at `requires_action`.** A thread reaches this idle state when a call waits on you and nothing else can proceed without an answer. The array names all calls waiting at that moment.

4. **Keep unanswered items when the status flips.** Your answer to the last waiting call moves the thread to `running`, but the move can come earlier. One answer can trigger it, and so can an accepted message, an update that removes a waiting call's tool, or a message from inside the session: a subagent's reply, a follow-up from the primary thread, or the notice that a workflow run ended. The thread can go idle again without the agent responding.

5. **Tell reviewers that order isn't preserved.** In a cloud environment, a thread's scripts share one shell, and the server can delay a `bash` call until the running one ends, whichever script made it. A call waiting for confirmation doesn't hold that shell, so later calls can go first.

6. **Recognize `end_turn`.** It appears when the agent waits with no open script and nothing unread, or after you interrupt it.